**Flagging incomplete days and assumed time zones**

A production day that contains fewer shifts than most days gets a warning, "Not a complete plant day: …", along with the shifts that are in. A run without a plant profile gets a closing note naming the assumed zone: "Times are plant local, assumed <zone>; no plant profile." Both notices belong to a single line of text, which is kept out of table form except when sources disagree. In the Claude for Manufacturing plugin, this is the freshness line of the morning-plant-pulse short Operations page.